A handler that wants a Claude Managed Agent's output will not find it in the notification that the session has gone idle. It has to pull the data itself, calling `sessions.events.list(id)` for the output and `sessions.retrieve(id)` for the session's metadata. The notification is kept small on purpose and holds just `{type, id}`. Anthropic's Slack quickstart (`managed-agents/slack/skill.md` in claude-quickstarts) calls it "a doorbell, not a delivery". The event in question is `session.status_idled`.